For a `~/` path to resolve to the place Claude Code's Read tool reads it, the home directory has to be known, so `HOME` and `USERPROFILE` are fetched once per load with `env.get`. Finding instruction files uses `fs.ancestors`, which comes back empty on a thin client with remote workspace files, the same as the engine's walk. Location comes from `session.root` and `session.cwd`, and reporting from `ui.log`, `telemetry.log` and `telemetry.mark`. Together these are everything called on `$` by agents-md, the built-in mod that loads `AGENTS.md` files.